**When a session ignores the operator's permission mode**

Someone picks a mode in claude.ai/code, or its mode dropdown shows Auto, and the first message of the session carries that mode with it. From then on the client's choice governs, and restarting the session on the runner doesn't bring back the operator's setting. What gets displaced is the `--permission-mode` flag appended in the wrapper script of a Claude Code self-hosted environment, the Team and Enterprise public beta for running cloud sessions on your own infrastructure. Any client that sets a mode has this effect; claude.ai/code is one example.